**I direct a research center with about fifteen scientists and outside collaborators. Should each of them apply to Anthropic's AI for Science Program individually?**

Anthropic recommends a different approach for multi-researcher programs: set up one account that represents the whole program and submit an application through the AI for Science application form. If it's approved, the free API credits are allocated to a single organization ID, and you can distribute them flexibly among your researchers. Keeping everything under that one organization makes it easy to add or remove collaborators as needed, monitor usage across the team, and ensure compliance with Anthropic's policies.